Compliance risk is one part of Kpler's maritime and commodities intelligence that Claude can read, and compliance officers who already use Kpler day-to-day are among the intended users. Two read-only tools in the Kpler MCP connector, a plugin in the Claude marketplace, cover compliance and risk: `kpler_get_vessel_risks` and `kpler_get_compliance_screening`.